After sending her first schema-shaped request from a terminal, a developer building a museum audio-guide tool scans the response for some special field that holds the exhibit data. She finds none and wonders whether she should switch from cURL to the `ant` CLI.

Switching would change nothing. With JSON outputs, the structured outputs feature configured through `output_config.format`, Claude puts the schema-following JSON in the response's text content block. That holds for a cURL request and for an `ant messages create` request alike. Her script should read that block and parse its text as JSON.

The script also needs a path for failure, because in rare cases a response might not match the schema. On models later than Claude 5.5, such as `claude-opus-5-6`, a stop reason can tell her when that has happened. Claude 5.5 and earlier models have their own separate structured outputs guidance.